**Worst-case planning: if we botch the Claude IP allowlist so badly that none of us can open its settings, is the organization stuck?**

No. When no admin or owner can reach the settings page for the IP allowlist (beta), contact Anthropic support at support.claude.com and ask them to turn off the allowlist.

That's the last step, so try the others first. Connect through a listed office network or VPN, or have an admin or owner on a listed network add the address (an owner or primary owner in Claude Enterprise). If the checkbox allowing access to the settings page from any IP address is selected, an admin (an owner in claude.ai) can fix the list from wherever they are.